Exposure differs between the parts of an outbound request. In Claude Managed Agents, content that the agent is handling often goes into the bodies it sends, so substituting a vaulted secret into bodies opens a broader surface than substituting it into headers. Most services look for an API key in a request header anyway, which makes the tighter choice the usual fit. When creating an `environment_variable` vault credential, you select that choice with `injection_location: {"header": true}`, which leaves `body` at `false`.